**Credential caching in Claude Code on Amazon Bedrock**

Credential caching means that Claude Code resolves the AWS default credential provider chain once and then holds the result in memory. The cached credentials are reused until five minutes before they expire. Credentials with no expiration are reused for one hour. One effect is that an SSO-backed profile asks IAM Identity Center for credentials about once per credential lifetime. An Amazon Bedrock API key is outside this mechanism, since it doesn't use the provider chain.